**Writing a runbook for MCP tunnel token leaks in Claude Enterprise. What should the first branch in the decision tree be?**

Make it the research preview check. Open the tunnel's page from **Organization settings > Tunnels** in claude.ai and look for any one of three signs:

- a **Beta** badge
- a **Beta token**
- no **Connect tokens** section

If one is present, start with the separate response for a research preview tunnel. The order matters, so this check comes before the others. Your second branch asks whether both kinds of token (setup and connect) or anything else, such as stored keys, a host, or an Owner's account, could be exposed, which leads to the guidance on when to respond to a compromise. The leaked-token steps come after those two checks.